Yuki wrote down which teams' shared allowances the Claude apps gateway should use first, restarted it, and saw no change except a warning in the boot log. Her `gateway.yaml` had only `pooled_priority_order: [eng-platform, eng-all]` under `admin`.

That field names the groups whose pooled budgets, the monthly limits a whole group spends against, the gateway tries first. It takes effect only alongside `pooled_conflict_rule: priority_list`. If groups are listed without that rule, the gateway ignores the list and logs a warning at boot. The corrected block has both keys:

```yaml
admin:
  pooled_conflict_rule: priority_list
  pooled_priority_order: [eng-platform, eng-all]
```

The dependency also runs the other way: `pooled_priority_order` is required when the rule is `priority_list`. The list accepts up to 50 group names, each appearing once and spelled as the identity provider sends it. Both fields require v2.1.319 or later.